Per-user usage rows carry timestamps only if the query asks for time buckets through `bucket_width`. Otherwise a row covers the whole requested range, whose two ends are each rounded down to the hour, and its timestamps are null. With buckets on, the inclusive UTC start of the bucket is given in `starting_at`, and the exclusive end, one `bucket_width` later, in `ending_at`, both in RFC 3339 format. This is how the legacy `GET /v1/organizations/analytics/user_usage_report` endpoint works for Claude Enterprise organizations using a `read:analytics` API key.